A commercial counsel at a restaurant chain began her week with three tasks: check a new vendor contract, find out which agreements were about to renew, and get sign-off on a term she couldn't approve herself.

The Commercial Counsel plugin in Anthropic's claude-for-legal repository has a command for each:

```
/commercial-legal:review vendor-msa.pdf
/commercial-legal:renewal-tracker
/commercial-legal:escalation-flagger
```

The first, whose form is `/commercial-legal:review [file]`, reviews a vendor agreement, NDA or SaaS subscription against the team's playbook, its recorded contract positions. The second shows what is renewing in the next 90 days and when the cancel-by deadlines fall. The third routes an issue to the right approver by matching it to the escalation matrix, and it drafts the ask to that approver. All three run when she invokes them, and what they produce is a draft for attorney review.